For "Claude in Production: Executive Briefings," its webinar series for executives and the leaders who work alongside them, Anthropic scheduled four sessions for the fall, with a start date of September 18. According to Anthropic's announcement of the series, each session runs live and includes audience Q&A, meaning questions from attendees.